Yuki, a systems administrator, wants a quick terminal check of her organization's invitations before she commits to writing a script. She has an API key in an environment variable but isn't sure which headers the request should carry.

The example call for the Claude API's List Invites endpoint sends two headers:

```bash
curl https://api.anthropic.com/v1/organizations/invites \
    -H 'anthropic-version: 2026-10-21' \
    -H "Authorization: Bearer $ANTHROPIC_API_KEY"
```

Authentication in this call is a bearer token: the `Authorization` header holds the word `Bearer` followed by the key from `ANTHROPIC_API_KEY`. That header sits in double quotes so the shell substitutes the variable. The `anthropic-version` header is an optional string on this endpoint, and the example sets it to `2026-10-21`. A successful request to `GET /v1/organizations/invites` returns a 200 response whose `data` array contains the invites.